**Q: Our org is about to get access to Enterprise Frontier Safeguards. Will our workspaces start using it right away, and can we back out ourselves if we change our minds?**

The answer to both is no. On Claude Platform on AWS, getting access to Enterprise Frontier Safeguards (EFS, in beta) leaves every workspace as it was with respect to EFS. An Organization Admin turns the feature on for each workspace as a separate step.

Access does have one organization-wide effect to know about: it turns on the Compliance API for your organization.

As for backing out, you can't remove the organization's access on your own. Contact your Anthropic account team and ask them to remove it.